Take stock of which kinds of tools your Messages API requests include before moving them to `claude-opus-5-6`. If the list has server tools as well as client tools, one more review is due, whatever model you run today. That review covers your tool loop. The Claude Opus 5.6 migration step is worded for the combination of the two kinds, so an application with only one kind doesn't meet its condition.